Despite how its name is spelled, `_request_id` belongs to the public interface of the Anthropic Python SDK. The underscore at the front does not restrict it to internal use, so application code is free to read the property and log it. It holds the ID of a Claude API request, a string in the style of `req_018EeWyXxfu5pfWkrYcMdjWG`.

```python
message = client.messages.create(...)
print(message._request_id)  # req_018EeWyXxfu5pfWkrYcMdjWG
```